**Q: Which events end an attestation no matter what kind of Security posture control it's on?**

Two apply to every control on the claude.ai Security posture page. The first is a person's action: someone changes the attestation or clears it. The second is the calendar: the attestation's end date, `review_date`, arrives.

An attestation is a person's recorded statement about a control, with the value `completed`, `accepted_risk` or `control_failed`. Saving one sets an end date 90 days after the save, unless the person chooses to save it without an end date.

Automatic and information-only controls have a further trigger, a change in the control's current value. An accepted risk on some automatic controls also ends when the check passes.